**Why does my account have hundreds of identical Managed Agents agents?**

*Our Go chat backend calls `agents.New` and then `sessions.New` every time a user sends a first message. I treated agents as throwaway objects. Was that wrong?*

Yes. In Claude Managed Agents an agent is persistent, so each of those calls creates another lasting agent. Calling `agents.New` (`client.Beta.Agents.New` in the Go SDK) in the request path is the mistake to remove.

Create the agent once and store the ID it returns. When a user starts a chat, call only `sessions.New` (`client.Beta.Sessions.New`) and point it at the stored ID:

```go
Agent: anthropic.BetaSessionNewParamsAgentUnion{
    OfString: anthropic.String(storedAgentID),
},
```

The one-time creation can live in setup code. The recommended option is a version-controlled agent definition file that you sync with the `ant apply` CLI command.